An open-source maintainer named Wes finds Claude a little too eager. It starts work the moment he pastes an issue, posts frequent updates, and opens pull requests before he has seen the approach. He has been searching the settings pages for switches.

In a Claude Code project (Projects is in public beta on Pro, Max, Ultra, Team, and Enterprise plans), he adjusts this by talking to Claude in the project conversation. He can say how many threads, meaning parallel tasks, to run at once, when to post updates, and when to open pull requests:

```text
Propose threads and wait for my go-ahead before starting them
Reuse an existing thread for follow-ups in the same area
Only post when something finishes or is blocked
Don't open a pull request until I've seen the plan
```

Claude keeps to these as instructions; they are not enforced settings.